**A separate Claude Console organization**

A separate Console organization is independent of an existing one and has its own members, billing, and Workspaces. It may be needed for a different legal entity or for separate billing. This differs from a Workspace, which is a collaborative space inside a single Claude Console organization where teams separate API resources by use case.